**Cheat sheet of batch methods for a Ruby wrapper class**

*Wrapping the Claude API's Message Batches in a Ruby service object. I've stubbed out create, retrieve, results, cancel, list. Right names?*

Four of the five are right. The Claude Ruby SDK has no `results` method; the call that reads a batch's output is `results_streaming`. All five operations hang off `client.messages.batches`:

```ruby
client.messages.batches.create(requests: requests)
client.messages.batches.retrieve(batch.id)
client.messages.batches.results_streaming(batch.id)
client.messages.batches.cancel(batch.id)
client.messages.batches.list
```

`create` submits the requests and returns the batch, `retrieve` lets you read its `processing_status`, `results_streaming` yields the result entries, `cancel` stops the batch, and `list` enumerates batches when you chain `auto_paging_each`. Rename your stub to `results_streaming`. For beta features, the namespace is `client.beta.messages.batches` instead.